**Resource**, **Scope** and **Allowed API paths** are set when an OAuth 2.0 authorization server is connected in Claude Tag. **Resource** is the API the returned token is scoped to, **Scope** is the space-separated scopes to request, and **Allowed API paths** lists the paths Claude may use. To change any of them, an admin removes the server and connects it again. The new connection comes without **Methods** or **Path prefixes** limits, and it stays that way until they're set again in the **Edit connection** dialog.